**Code-level defenses in a Zoom Team Chat backend**

Several remedies in the Team Chat troubleshooting guide of the partner-built Zoom plugin (anthropics/knowledge-work-plugins) are written into the app itself.

The first concerns addresses that change. On ngrok's free plan the URL differs after every restart. Apart from paying for persistent URLs through an ngrok auth token, a developer can read the value from `process.env.WEBHOOK_URL` for flexibility.

Routes can change too. A `404` on `/team-chat/api/channel/*` comes from a mismatch between the old and new demo structure. New pages should use `/team-chat/user-demo` and `/team-chat/bot-demo`, while the backend keeps `/api/channel/list`, `/api/channel/messages` and `/api/channel/message` as compatibility routes if older UI still calls them.

Rate limiting calls for exponential backoff, meaning retries with growing waits. The guide's `retryWithBackoff(fn, maxRetries = 3)` singles out one status:

```javascript
if (error.status === 429) {
  const delay = Math.pow(2, i) * 1000;
  await new Promise(resolve => setTimeout(resolve, delay));
} else {
  throw error;
}
```

Here `i` is the loop counter and the delay is in milliseconds. Other errors are rethrown immediately, and 'Max retries exceeded' is thrown when retries run out.

Logging makes webhook traffic visible:

```javascript
app.post('/webhook', (req, res) => {
  console.log('=== Webhook Received ===');
  console.log('Event:', req.body.event);
  console.log('Payload:', JSON.stringify(req.body.payload, null, 2));
  console.log('Headers:', req.headers);
  // ... handle webhook
});
```

For tokens, a `test-token.js` script calls `getChatbotToken()` from `./utils/auth` and prints just the first 20 characters of the result.